An insurance team already lets Claude use its claims-lookup MCP server through an MCP tunnel in Claude Enterprise. An engineer has just deployed another install of the same tunnel with Docker Compose. His test question got a good answer from Claude, but the new install's log stayed empty.

That answer doesn't verify the new install. For another install of an existing tunnel, the evidence has to appear in that install's own `mcp-proxy` log, where `mcp-proxy` is the tunnel stack's proxy. Repeat the test until it does: have a signed-in member ask Claude to use one of the connector's tools in claude.ai, then check the new install within 2 minutes.

```bash
docker compose logs --since 2m mcp-proxy | grep "request completed"
```

Stop once this install shows `request completed` with status `200` or `202` on a line with the connector's hostname in `request_host`.